**Steps to disable Claude's memory for one chat on web or desktop? And can I do it mid-chat?**

Not mid-chat. The per-chat memory setting is fixed once the first message goes out, so you have to switch it off beforehand, and changing it afterward means opening a new chat.

On the web or in Claude Desktop:

1. Start a new chat.
2. Click "+" in the message box.
3. Click "Memory" to turn it off for this chat.
4. Send your first message.

Once that message is sent, look beside the chat title: a crossed-out memory icon confirms that memory is off for the conversation. A chat with memory on carries no icon at all.